`ANTHROPIC_GOOGLE_CLOUD_WORKSPACE_ID` holds the workspace ID for Claude Models on Google Cloud (Anthropic managed), and its companion `ANTHROPIC_GOOGLE_CLOUD_PROJECT` holds the Google Cloud project ID. Once exported, both are picked up by the beta SDK client, `AnthropicGoogleCloud`, and by the `ant` CLI, provided the CLI version supports this offering.

```bash
export ANTHROPIC_GOOGLE_CLOUD_PROJECT="my-project-id"
export ANTHROPIC_GOOGLE_CLOUD_WORKSPACE_ID="wrkspc_01AbCdEf23GhIj"
```

Replace the sample values with your own project ID and workspace ID.